Each conversation gets its own state object when a PHP application uses client-side refusal fallbacks, in which `RefusalFallbackMiddleware` from the Anthropic PHP SDK retries refused `->beta->messages` calls. Two conversations therefore mean two objects. The object travels as `requestOptions: ['fallbackState' => $state]`, and its class is `BetaFallbackState`.

```php
$stateA = new BetaFallbackState(); // first conversation
$stateB = new BetaFallbackState(); // second conversation
```